# What You Host Yourself: Browsers and Sandboxes on the Claude Platform

Some Claude Platform features act inside an environment that the developer operates. Two releases from August 19, 2026 illustrate the arrangement, and they solve different problems.

The first is the browser use tool, `browser_toolset_20260801`. It launched as a client toolset: the browser being driven was one that the developer's application hosted. Its working area was the browser viewport rather than an entire desktop. Within that area it did more than take screenshots and click. It read the page itself, including the accessibility tree, elements, forms, and tabs, and it supplied element references, form input, tab management, and download reporting. File upload was available only as an opt-in.

The second concerns Claude Managed Agents sessions that run in a self-hosted sandbox. From that date, these sessions could attach memory stores. The SDK workers for Python, TypeScript, and Go handled the transfer in both directions. Each attached store was downloaded into the sandbox at its `mount_path`, and whatever the agent changed was synced back to the store.

A Managed Agents agent reaches the web differently, through `web_search` and `web_fetch` in `agent_toolset_20260401`. The same day's update let developers limit which sites those tools could reach by setting `allowed_domains` or `blocked_domains` on the tool's entry in the `configs` array. Entries were identified by `name`, with `type` optional, and earlier requests carrying only `name`, `enabled`, and `permission_policy` still worked.

A developer who needs Claude to operate pages and forms in an application-hosted browser wants the browser use tool. One whose self-hosted Managed Agents session must read and update stored memory wants an attached memory store.